**Q: Bedrock or Google's Agent Platform as the backend for Claude Desktop. Where does chat content go, and what decides our compliance posture?**

With either one configured as the provider, Claude Desktop on third-party (3P) mode sends conversation content only to your configured inference endpoint and stores it on the local device. At the endpoint, Google Cloud governs data handling for Google Cloud's Agent Platform, and Amazon Bedrock governs it for Bedrock.

Two things determine the compliance posture of the deployment: your inference provider and the device environment that you control. Since conversations are kept on the local device, a review should look at those devices as well as the provider. This description does not carry over to Claude Platform on AWS or Claude Models on Google Cloud (Anthropic managed), which send conversations to Anthropic.